A financial blogger has deployed an AI money assistant and is about to post the link for readers. Before doing so, she should know who pays. The deployed runtime of the CopilotKit finance assistant quickstart, from anthropics/claude-quickstarts, has no auth, and every message spends the owner's API credits.

The README advises one of these measures before sharing it: set `ALLOWED_ORIGINS`, keep the URL private, or put auth in front of the runtime. `ALLOWED_ORIGINS` is a server environment variable that takes comma-separated CORS origins, the web origins from which browsers may call the server. Its default is to allow all origins, so an untouched deployment has no such restriction. For local overrides, she can copy `.env.example` to `.env`.